Managed Agents IDs in the Claude API's Create Deployment example (beta, `POST /v1/deployments`) start with a prefix that shows the kind of object. `depl_` begins a deployment ID, `agent_` an agent ID, `env_` an environment ID and `vlt_` a vault ID. The vault IDs appear in the `vault_ids` array, for instance `vlt_011CZkZDLs7fYzm1hXNPeRjv`.